**Q: Which beta flag and version value go with a request to read a Managed Agents memory store? I don't want to guess the dates.**

Anthropic's example requests for the Claude API's beta Retrieve a Memory Store endpoint (`GET /v1/memory_stores/{memory_store_id}`) use this pair:

```
anthropic-version: 2026-10-21
anthropic-beta: agent-memory-2026-07-22
```

The beta value is `agent-memory-2026-07-22`, and the version value sent with it is `2026-10-21`. Be careful not to mix up the two dates, since they differ. The same pair appears in the examples for the Claude API at `api.anthropic.com`, for Claude Platform on AWS, and for Google Cloud (Anthropic managed); what changes between those platforms is the URL, the authentication and how a workspace ID is passed. Both headers are defined as optional parameters of the endpoint, yet each of these examples includes them.